**Q: Reading the Zoom plugin's `callZoomAPI` sample, it looks like it won't sleep a full day or more when the daily quota is exhausted. Do I have that right?**

You do. In this backoff example from the Zoom plugin's rate limiting guide (Anthropic's knowledge-work-plugins repository), a 429 response with a `Retry-After` header is treated as a daily limit. The code sleeps and retries only when the computed wait is positive and under 86,400,000 ms, which is 24 hours. Otherwise it throws a daily rate limit error:

```javascript
const waitMs = new Date(retryAfter) - Date.now();
console.warn(`Daily limit hit. Retry after: ${retryAfter}`);
if (waitMs > 0 && waitMs < 86400000) {
  await sleep(waitMs);
  continue;
}
throw new Error(`Daily rate limit hit. Retry after ${retryAfter}`);
```

Here `retryAfter` holds the header's value, and `sleep` pauses for the given milliseconds.